Before a dollar amount, a multiplier or a published savings figure goes into a Claude API cost report or into code, it needs a current reference behind it. Memory doesn't qualify, whichever model is involved. If no current figure can be obtained and someone still insists on a number, it carries the label "unverified - from memory" everywhere it appears. The references that avoid this label are Anthropic's live Pricing page, for each model's rates and multipliers, and its Cost Optimization page, for measured expectations and the starting-model recommendation.